**Existing Content or a New Project: Two Ways to Use the Sanity Connector in Claude**

The Claude marketplace listing for the Sanity connector, an integration that lets Claude work with a user's Sanity content, presents two modes of use. The table sets them side by side and pairs each with the tools whose names relate to it. The pairing is a reading aid based on those names.

| | Working with existing content | Starting a new project |
|---|---|---|
| What the listing claims | Run content audits, update documents, coordinate releases, find anything across projects | Set up schemas, content and configuration just by chatting with Claude |
| Document tools | `query_documents`, `get_document`, `create_version`, `publish_documents`, `discard_drafts` | `publish_documents` |
| Schema tools | `get_schema`, `list_workspace_schemas` | `deploy_schema` |
| Project, dataset and configuration tools | `list_organizations`, `list_projects`, `get_project_studios`, `list_datasets`, `list_embeddings_indices` | `create_project`, `create_dataset`, `add_cors_origin` |

In the first column, most names begin with get, list or query, which fits tasks such as auditing content or searching across several Sanity projects. The exceptions are the three tools named for versions, publishing and drafts.

In the second column, the verbs are publish, deploy, create and add. The listing's claim is that an entirely new Sanity project can be built through conversation, and the connector has a creation tool named for projects, another named for datasets, a deployment tool named for schemas and one tool named for CORS origins.